Reports V2 (CX Analytics) is a group of Zoom Contact Center API endpoints in the Zoom plugin's granular OAuth scopes reference. Each of its historical dataset endpoints has a scope of its own, in the form `contact_center:read:dataset_<name>:admin`. The seven dataset resources are `dataset_queue_performance`, `dataset_flow_performance`, `dataset_disposition`, `dataset_agent_timecard`, `dataset_engagement`, `dataset_outbound_dialer_performance` and `dataset_agent_performance`. The Zoom plugin is a partner-built Claude plugin in Anthropic's knowledge-work-plugins repository.